The QuickDesign UGC video pipeline, the QuickDesign skill's method for talking-avatar promo videos, relies on Seedance 2.0 reference-to-video (R2V) to produce speech itself. For each segment, Seedance 2.0 generates dialogue audio that matches the speech quoted in the prompt and lip-syncs it inside that segment. A separate text-to-speech (TTS) pass and a separate lipsync pass are therefore unnecessary. The spoken line goes into the segment prompt in this form:

```
He/She/The person says: "<verbatim quoted speech>".
```